The scope of a resumption token in Resumable Messages, a Claude Messages API beta feature, is the organization and workspace that received it. No other organization or workspace can use that token to continue the turn. An `available_on_other_model` token carries one more restriction, since it is tied to the platform as well. For requests on Amazon Bedrock (`bedrock-mantle` and `bedrock-runtime`), the AWS account stands in for both the organization and the workspace.